`max_tokens` covers thinking plus response text on Claude Fable 5.2 (`claude-fable-5-2`), where thinking is always on. A value chosen for a Claude Opus 5 workload that ran with thinking disabled should be revisited during migration. Response parsing in the same workloads needs a look as well. `thinking` blocks come first in the content, so code that reads by position, such as `content[0].text`, should select blocks by `type`. In Python:

```python
text = content[0].text  # Before: by position
text_blocks = [b for b in content if b.type == "text"]  # After: by type
```